An agent that cannot use Sentry's MCP tools may be blocked in either of two places in the Sentry autofix quickstart (`managed-agents/sentry-autofix`). If the five tools were disabled or switched to `always_ask` in the Console, the Claude Managed Agents session skips Sentry calls or sits waiting for a confirmation until they are enabled and set to always allow again. If `environment.yaml` no longer contains `allow_mcp_servers: true`, the line has to be put back and `./agents/setup.sh` run once more; this second fault is reported as `mcp_egress_blocked_error`.